`claude_args` and `settings` are two inputs for configuring the Claude Code Base Action, the GitHub Action that runs Claude Code in workflows. Whatever is placed in `claude_args` is handed directly to the Claude CLI as additional arguments. The `settings` input takes Claude Code settings in either of two forms, an inline JSON string or a path to a settings JSON file. This step uses a file path:

```yaml
- name: Run Claude Code with settings file
  uses: anthropics/claude-code-base-action@beta
  with:
    prompt: "Your prompt here"
    settings: "path/to/settings.json"
    claude_args: '--allowedTools "Bash(git:*),Read,Glob,Grep"'
    anthropic_api_key: ${{ secrets.ANTHROPIC_API_KEY }}
```